**Q: What's the difference between putting `"Bash"` and `"Bash(rm *)"` in the Agent SDK's disallowed tools?**

The two entries act on different layers. In the Claude Agent SDK, the disallowed tools option (`disallowedTools` in TypeScript, `disallowed_tools` in Python) covers both availability, meaning whether a tool is in Claude's context, and permission, meaning whether a call is approved.

A bare built-in name removes the tool from Claude's context:

```typescript
disallowedTools: ["Bash"]
```

A scoped rule leaves the tool in context and denies the calls that match it as written:

```typescript
disallowedTools: ["Bash(rm *)"]
```

Choose the bare name when Claude shouldn't have Bash at all. Choose the scoped rule when Claude should keep Bash but calls matching that pattern should be denied.